**A reviewer flagged my Python line `if m.capabilities.image_input:` for checking vision on a Claude model. What's wrong with it?**

Two things need fixing. First, `capabilities` on a Models API model object in the Python SDK is either a typed object or `None`, so it has to be guarded before you go any deeper. Second, the answer lives in the `.supported` flag at the leaf, meaning the end of the capability path, and your line stops one step short of it. The corrected version:

```python
m = client.models.retrieve("claude-opus-4-8")
if caps := m.capabilities:
    vision = caps.image_input.supported
```

Deeper paths follow the same rule, as in `caps.thinking.types.adaptive.supported`.